**Resumable Messages on the Messages API: one shared support table**

Resumable Messages, which continue a paused assistant turn in a later request, have beta status on the Messages API. The Claude API, Claude Models on Google Cloud (Anthropic managed), Claude Models on Google Cloud (Google managed) and Microsoft Foundry (hosted on Anthropic) all support the same models:

| Family | Versions |
| --- | --- |
| Claude Fable | 5.2, 5.1, 5 |
| Claude Mythos | 5.2, 5.1, 5 |
| Claude Opus | 5.6, 5.5, 5, 4.8 |
| Claude Sonnet | 5.6, 5.5, 5 |
| Claude Haiku | 5.5 |

Requests need the beta header `resumption-2026-10-08`.